Searching, adding to and revising a Loopio content Library from Claude each have a tool named for the job. Search is covered by `search_library_entries`, new entries by `create_library_entry`, and changes to existing entries by `update_library_entry`. These three Library tools are among the twelve in the Claude Marketplace listing for the Loopio plugin, which connects Claude to Loopio's RFP (request for proposal) and proposal response platform.